**About half as many conversations needing a person**

The share of conversations in which a person had to help close the deal dropped by about half, Carl Johnson of Anthropic reported in September 2026. Improvements to the experience were shaped by a stream of stated reasons for hand-offs to reps, most of which, in the early period, pointed to tasks that customers could not yet complete alone in the self-service products. The explanations came from Anthropic's buying agent, which says why whenever it escalates a buyer, and Johnson's lesson was to "Treat every agent to rep escalation as feedback."